To keep the Claude Duet research preview from looking through your earlier conversations, open **Settings > Your Claude**. On the older Settings layout, the place to go is **Settings > Memory** instead. The control you switch off there is shared between Claude and Claude Duet, since both rely on one setting for searching past chats. Its name is **Search and reference chats**.